**Worked Example: Matching Earnings and Merger Questions to Tool Names**

An analyst has added S&P - Deterministic Retrieval, a Claude marketplace plugin for S&P Global data, and is preparing a note on one company's earnings and deal activity. The plugin's listing names company-specific research and transcript intelligence among the uses it calls ideal, together with financial analysis and multi-entity comparisons. The exercise is to sort the analyst's topics by the tool names that correspond to them.

**Part one: earnings and transcripts.** Four tools belong here.

| Topic | Tool whose name matches |
|---|---|
| Earnings | `get_earnings_from_identifiers` |
| Latest earnings | `get_latest_earnings_from_identifiers` |
| Next earnings | `get_next_earnings_from_identifiers` |
| A transcript | `get_transcript_from_key_dev_id` |

Three of the four names end in `_from_identifiers`. The transcript tool differs, ending in `_from_key_dev_id`.

**Part two: mergers and transactions.** Three tools belong here.

| Topic | Tool whose name matches |
|---|---|
| Mergers | `get_mergers_from_identifiers` |
| Information on a merger | `get_merger_info_from_transaction_id` |
| A company's advisors in transactions | `get_advisors_for_company_in_transactions` |

Only the first of these uses the `_from_identifiers` ending. The second is named for a transaction ID, and the third has no `_from_` element at all.

**Result.** The analyst's seven topics line up with seven tools in S&P - Deterministic Retrieval, four named for earnings or transcripts and three for mergers or transactions.